**So with Ralph Loop, Claude's last answer gets piped back in as the next prompt, like it's having a conversation with itself?**

No. In the Ralph Loop plugin for Claude Code, Claude's output is not fed back as input, and Claude does not talk to itself. The word "self-referential" describes something else: Claude sees its own previous work in the files and in the git history. The prompt stays the same on every iteration, and what carries over is the work saved in files. Each iteration therefore looks at earlier attempts and builds incrementally toward the goal.